**The Cowork Design and Engineering plugins**

The Design plugin in Anthropic's Cowork speeds up design workflows by generating critique frameworks, drafting UX copy, running accessibility audits, and structuring user research plans. The Engineering plugin targets day-to-day engineering work: writing standup summaries, coordinating incident response, building deploy checklists, and drafting postmortems. Anthropic introduced both as pre-built plugin templates on February 24, 2026.